**Q: I'm brand new to the Vouch plugin from the Claude marketplace. How do I set up a project, and which files will I end up with?**

Start with vouch-init, the Vouch component that scaffolds a new vouch pipeline project. It works interview-style. The output can include four things: a pipeline.md file describing the stages of the pipeline, a budget.json wallet, a checklist.md witness template, and an initial state file. Two of these, budget.json and checklist.md, are optional. The pipeline.md file is the one that the vouch-stage subagent later reads to get the description of the stage it has to execute.